# How to turn off crash and error reports in Claude Desktop on 3P

These steps are for administrators of Claude Desktop on third-party (3P), the app deployed with a provider such as Amazon Bedrock or Microsoft Foundry.

1. **Choose the timing.** Anthropic recommends leaving essential telemetry (crash reports, error stack traces, performance timings) enabled during initial rollout. Turning it off puts you on a manual support model: Anthropic gets no crash or error reports from your fleet, so your team gathers application logs from affected machines and sends them to Anthropic directly.

2. **Find the current state.** `disableEssentialTelemetry` and `disableNonessentialTelemetry` are `false` by default. Devices configured by a bootstrap server treat both as `true` until the server's response sets them, so reports may already be off there.

3. **Set `disableEssentialTelemetry` to `true`.** The app and Claude Code then send Anthropic no crash or error reports. With the Enterprise Admin Console, you switch the category on the **Telemetry & updates** page.

4. **Account for the wider reach.** The key also ends product analytics and Claude Code's usage telemetry. Versions before Claude Desktop 20.24353.0 need both keys at `true` to end those two. If the Claude API is your provider, usage metrics for your organization's own reports keep flowing until `disableNonessentialTelemetry` is `true` too. Product analytics continue only with both keys at `false`.

5. **Don't substitute the console's disk switch.** On Claude Desktop 2.7032.0 and later, **Keep only your organization ID and restrictions on disk** in the Enterprise Admin Console stops the app's crash reports even with `disableEssentialTelemetry` at `false`. It does less than the key, because error stack traces and performance timings still go out.